Deciding when a law clinic student takes on a real case is the professor's call. Finishing the plugin's onboarding, with its practice intake, practice draft and research roadmap, does not amount to a certification of readiness. This limit is written into the `/ramp` skill, the semester onboarding walkthrough of the legal-clinic plugin in Anthropic's claude-for-legal repository.